Lena is building a tool for a podcast studio that records interviews over Zoom. Messages are pouring in, and she needs to send the sound to one place, the text of what was said to another, and typed comments to a third.

The RTMS lifecycle guide in the Zoom plugin, a partner-built Claude plugin, gives the numbers she needs. RTMS is Zoom's flow for streaming live media from meetings, webinars and Video SDK sessions, and each kind of media data has its own message type. Audio is 14, video is 15, share is 16, transcript is 17 and chat is 18. This data arrives after the client has sent Client Ready (`msg_type` 7) to the signaling socket. Lena's tool can read the type on each message and route 14 to the audio recorder, 17 to the transcript file and 18 to the chat log.